**LLM-based grading with a rubric**

LLM-based grading uses a model such as Claude to evaluate an output. The grader receives a detailed rubric along with the output to be graded. It evaluates that output against the rubric and returns a binary result, either "correct" or "incorrect". This procedure is recorded in the evaluation answers of the Claude Cookbook guide "Retrieval augmented generation", which was published on July 2, 2024.